**Do users need fresh invites when Standard and Premium seats go away?**

An admin preparing a Claude Enterprise org for the retirement of Standard and Premium seats can skip two chores: sending invitations a second time, and stripping out each seat by hand to add it again. Every existing seat simply becomes a Claude Enterprise seat where it stands. This in-place conversion is why the Claude Enterprise seat migration involves no reissuing of seats.